**Retrieving a Claude Tag Bundle's plugins only shows me the current IDs. I take it changes to that list go unrecorded?**

They are recorded. A plugin change on a Claude Tag Bundle records an event, and that event is one of the Claude Tag Activity Feed events. The read response holds the Bundle's ID and its `plugin_ids` list, so look to the Activity Feed event for a record of the change itself.

The record is useful because these changes have real effects. A Bundle gives Claude tools in the Slack channels and workspaces it's attached to, an added plugin's hooks and MCP servers run in sessions that use it, and an update can end a running session and start a new one. The Claude Tag API is in beta, for Claude Enterprise organizations only.